**We can't find our current PM plan. Does breakdown-to-next-report still include the PM step, just in a weaker form?**

Yes, that is how it works. One output of this Claude for Manufacturing skill is a PM plan adjustment drafted for the planner. When the current PM plan is unavailable, that step degrades to a recommendation that begins by asking what today's interval is. The skill is emphatic that the step is not dropped: "The step stays either way." If you know the interval at which the asset is serviced now, have it ready, because that is the first thing the recommendation will ask for.